The Claude API's Delete RBAC Group endpoint (beta, Claude Enterprise organizations only) can be called from curl like this:

```bash
curl https://api.anthropic.com/v1/organizations/rbac_groups/$RBAC_GROUP_ID \
    -X DELETE \
    -H 'anthropic-version: 2026-10-21' \
    -H "Authorization: Bearer $ANTHROPIC_API_KEY"
```

`$RBAC_GROUP_ID` holds the ID of the group to delete, and `$ANTHROPIC_API_KEY` travels as a Bearer token in the `Authorization` header. The command cannot delete a group provisioned by an identity provider (source type `"scim"`) while a directory is connected.